**Your chosen classifier isn't used, and nothing is wrong**

Not every mismatch between the classifier you chose and what reviews actions in Claude Code auto mode is an error. Check `/status` first: Auto mode server reading Enabled means server-side review is doing the checking, apart from actions the server skips. Then read the debug log, where an Anthropic-configured classifier model, if reported, is the one reviewing. Both take priority over the model in `CLAUDE_CODE_AUTO_MODE_MODEL`, available from v2.1.302, and neither requires action.